**Reading the version number to tell the C# clients apart**

A version number tells a C# developer which library a reference to the `Anthropic` NuGet package points at. Version 3.X or lower means the tryAGI SDK, which the community built. Version 10 or higher means the official Anthropic C# SDK for the Claude API. Because the package name changed hands, continuing with the community client requires updating the reference to its new home on NuGet, `tryAGI.Anthropic`.